"Meeting SDK (Android) Pointers", a reference file in the Zoom plugin for Claude, opens its practical guidance with a baseline check: "Verify you can join a meeting with default UI first." The advice concerns the Zoom Meeting SDK on Android. The file sits at `skills/meeting-sdk/references/android.md` in the plugin's directory, `partner-built/zoom-plugin`, in the anthropics/knowledge-work-plugins GitHub repository.